**Worked example: from two manifest rows to a ranking**

The variant manifest contract in the claude-for-manufacturing plugin (GitHub repository anthropics/claude-plugins-official) includes an example study, `TS-2026-014`. A variant manifest is the table of design variants that the `design-space-explore` skill hands to the `trade-study-report` skill. Two of the study's generated variants appear below, trimmed to a few fields:

```yaml
  - variant_id: V-001
    parameter_values: { wall_thickness: 3.0, rib_count: 2 }
    status: generated
    properties:
      mass: { value: 0.351, uom: kg }

  - variant_id: V-002
    parameter_values: { wall_thickness: 3.5, rib_count: 3 }
    status: generated
    properties:
      mass: { value: 0.418, uom: kg }
```

These rows cannot be ranked from the manifest alone. `trade-study-report` loads the trade study matrix separately, and along with it the direction of each criterion and the constraint compliance information, neither of which the manifest carries.

**Direction.** The contract names mass and cost as lower-is-better criteria and notes that some other criteria are higher-is-better. With mass treated as lower-is-better, V-001 at 0.351 kg comes ahead of V-002 at 0.418 kg on that criterion. If mass were marked higher-is-better by mistake, V-002 would come ahead. The contract describes this inversion as silent.

**Compliance.** Suppose V-001 violated one of the study's hard requirements. Under the contract, `trade-study-report` checks constraint compliance separately from scoring, so V-001 would be "disqualified, not low-scoring". Its lighter mass would not change that outcome. Handing V-001 a poor score and leaving it among the scored options would mix the two steps, which the contract calls a common error.